`value` is the field that picks the action for each entry of the `limits` array when Claude's Rate Limits API (Admin API) updates a workspace. An integer of zero or greater is saved as the workspace's override for the limiter named in `type`. A `null` deletes that override, and the workspace inherits the organization's value once more. The first entry here sets and the second clears:

```json
{
  "limits": [
    { "type": "output_tokens_per_minute", "value": 400000 },
    { "type": "requests_per_minute", "value": null }
  ]
}
```

Workspace limits can't be set on Claude Platform on AWS.